Seven historical datasets in Zoom Contact Center are each read under a separate OAuth scope, according to the granular scopes reference in the partner-built Zoom plugin for Claude:

```
contact_center:read:dataset_queue_performance:admin
contact_center:read:dataset_flow_performance:admin
contact_center:read:dataset_disposition:admin
contact_center:read:dataset_agent_timecard:admin
contact_center:read:dataset_engagement:admin
contact_center:read:dataset_outbound_dialer_performance:admin
contact_center:read:dataset_agent_performance:admin
```

No single scope is listed as covering all seven. The endpoints that list this data, such as List historical engagement dataset data, belong to the group named Reports V2 (CX Analytics).